**Programmatic access for MCP tunnel hosts**

Programmatic access is the recommended way for a host running MCP tunnels on Claude Platform (research preview) to authenticate to the Tunnels API. The setup component authenticates with Workload Identity Federation, then fetches the tunnel token, generates a certificate authority (CA) and a server certificate, and registers the CA with Anthropic. The host must have an OIDC identity provider, for example a cloud VM metadata server or SPIFFE. A host without one uses the manual flow instead.